**Amazon Bedrock endpoint for the Claude Messages API (curl)**

On Amazon Bedrock, the Claude Messages API is reached at `https://bedrock-mantle.$AWS_REGION.api.aws/anthropic/v1/messages`. The curl request is signed with AWS SigV4 for the service name `bedrock-mantle`. The access key and secret key go in `--user`, and the session token goes in the `x-amz-security-token` header. The request also sends `Content-Type` and `anthropic-version`.

```bash
curl https://bedrock-mantle.$AWS_REGION.api.aws/anthropic/v1/messages \
    -H 'Content-Type: application/json' \
    -H 'anthropic-version: 2026-10-21' \
    --aws-sigv4 "aws:amz:$AWS_REGION:bedrock-mantle" \
    --user "$AWS_ACCESS_KEY_ID:$AWS_SECRET_ACCESS_KEY" \
    -H "x-amz-security-token: $AWS_SESSION_TOKEN" \
    -d '{
          "max_tokens": 1024,
          "messages": [{"content": "Hello, world", "role": "user"}],
          "model": "anthropic.claude-opus-5-5"
        }'
```